**Decision guide: matching a data task to a Claude product**

Anthropic has announced several products for analysis, planning and presentation inside Claude. The cases below pair a task with the announcement that addresses it.

*You need a calculation carried out in code.* Look at the analysis tool in Claude.ai. With it, Claude writes JavaScript and executes that code within Claude.ai itself. Anthropic says the tool makes precise data analysis and real-time insights possible and that it gives "mathematically accurate results."

*You want to brainstorm, build a sheet, or share data.* Anthropic introduced Claude Whiteboards, Claude Sheets, and Claude Data together. As Anthropic described them, they let users brainstorm on whiteboards, build sheets, and share data, all directly in Claude.

*Your goal is a live dashboard or an animated explainer.* The relevant post is titled "Build live dashboards and animate explainers with Claude." It announced Claude Dashboards and Claude Motion, both of which were in beta at the time of that announcement.

*You are on the Free plan and want Docs, Slides, or Design.* That same dashboards post said these three were out of beta and on every Claude plan, including Free.

In summary, as of "Build live dashboards and animate explainers with Claude," the status of the five products it named was:

- In beta: Claude Dashboards and Claude Motion.
- Out of beta and on all Claude plans, Free among them: Docs, Slides, and Design.